**Q: We route Claude Code through an LLM gateway with our own model aliases. How does a pricing row keyed by an alias behave, and what wins if two rows could both match?**

A row under `overrides` in the managed `modelPricing` setting has narrow reach when its key isn't a built-in model's ID. With a gateway model alias or any other such key, Claude Code applies the row to that one ID only. A row keyed by a built-in ID like `claude-sonnet-4-6` differs, because it extends to that model's dated snapshot and provider-specific IDs.

On overlap, the exact match wins. When a model ID equals one of your keys and also falls under a row keyed by a built-in model's ID, Claude Code uses the row whose key matches exactly. The setting needs v2.1.242 or later.